**Q: Runlayer Agents: can they run unattended and show up in Slack?**

Yes to both, according to Runlayer's Claude Marketplace listing. An agent built with Runlayer Agents can run on a schedule or fire on an event trigger, so it does not depend on someone starting it each time. Turning it on in Slack takes one click. Each agent can also be equipped individually with three kinds of capability: connectors, skills and subagents. Runlayer Agents is the agent-building feature of Runlayer, an AI security and enablement platform powered by Claude, and the agents themselves are governed agents created from natural language prompts.